Setup is finished for a trivia-night app's AWS account, and the Python developer wants one round trip to confirm that Claude answers before writing the question generator.

On Claude Platform on AWS, the `AnthropicAWS` client (in beta) sends a message through `client.messages.create`. With `AWS_REGION` and `ANTHROPIC_AWS_WORKSPACE_ID` in the environment and credentials available, this calls Claude Opus 5.6:

```python
from anthropic import AnthropicAWS

client = AnthropicAWS()

message = client.messages.create(
    model="claude-opus-5-6",
    max_tokens=1024,
    messages=[{"role": "user", "content": "Hello!"}],
)
print(message)
```

One check comes first for any organization with a Zero Data Retention (ZDR) arrangement: confirm that it applies to Claude Opus 5.6 before calling `claude-opus-5-6`. That model is a Covered Model, which requires 30-day data retention unless the organization qualifies to use it under ZDR. The Anthropic account representative can say whether it qualifies.